Where does the model's output begin in a response that involved MCP connector servers? The position varies, so index zero is not a safe guess. Each server whose tool list the API fetched for that response contributes one leading block, and those blocks precede anything the model produced. Their type is `mcp_tool_listing`, and they come with the `mcp-client-2026-09-15` beta on the Claude API and on Claude Models on Google Cloud (Anthropic managed). Any code written around `content[0]` has to skip over them before treating a block as the model's.